**What checks does a host run on skill files coming from an MCP server?**

For skills that have a manifest, the MCP Skills extension (`io.modelcontextprotocol/skills`) requires three things of the host. The manifest is the list of file URIs, sizes and digests in the skill entry, and the host keeps that entry while it acts on the skill.

1. File reads MUST be restricted to URIs in the retained manifest.
2. Each file's raw byte size and SHA-256 digest MUST be verified before the file is used.
3. The host MUST parse the frontmatter of `SKILL.md` and compare it field-by-field with the entry's `frontmatter`.

A matching digest for `SKILL.md` therefore doesn't finish the job, because the frontmatter comparison is a separate requirement.